**How to set up Entra broker sign-in with an access token in Claude Desktop on 3P**

These steps suit an organization on Microsoft Entra ID whose gateway validates tokens as an OAuth resource server. They need Claude Desktop on 3P version 2.7032.0 or later. The broker is the operating system's Entra sign-in component: Web Account Manager on Windows and Company Portal on macOS. It does not work on Linux.

1. Set `inferenceIdpAuthFlow` to `broker`. This flow can satisfy Conditional Access device and token-protection policies.
2. In `inferenceIdpOidc`, give `issuer` the form `https://login.microsoftonline.com/{tenant-id}/v2.0`. The broker works only with Entra ID.
3. Add the broker's redirect URIs to the Entra ID application registration.
4. Change `bearerTokenType` from its default, `id_token`, to `access_token`. An ID token's audience (`aud`) is the `clientId`, while an access token's audience has to be your gateway, proxy, or server.
5. Put the gateway's API scope in `scopes`, because Entra ID derives the audience from the scopes.
6. If sign-in should carry on in the system browser when the broker is missing or reports a fault, turn on `browserFallback`.

```json
{
  "inferenceCredentialKind": "external-idp",
  "inferenceIdpAuthFlow": "broker",
  "inferenceIdpOidc": {
    "clientId": "<client-id>",
    "issuer": "https://login.microsoftonline.com/{tenant-id}/v2.0",
    "bearerTokenType": "access_token",
    "scopes": "api://<server-app-id>/.default",
    "browserFallback": true
  }
}
```

The fallback has prerequisites and side effects. The redirect URIs of both flows must be registered, so the browser flow's `http://127.0.0.1/callback` belongs in the registration too, and `resource` must stay unset. Once a fallback has happened, the app stores any refresh token that the identity provider returns. A Conditional Access policy that checks the device can still refuse the browser sign-in.